**Where the format of a tax packet comes from**

An owner's saved choice decides what form a quarterly estimate or a 1099 package takes, and a markdown file is never the automatic fallback. That choice lives in the `## Business context` block, under `Output preference`, and the rule for honoring it comes from the shared style guide at `../../shared/artifact-style.md`. Claude is given this instruction by tax-season-organizer, a skill in the small-business plugin that Anthropic publishes in the anthropics/knowledge-work-plugins repository on GitHub.